A stacked area chart of revenue by product or segment, a stacked bar chart of revenue by geography, a 2-way heatmap of discounted cash flow (DCF) sensitivity, and a horizontal bar chart of valuation ranges known as the football field must all be present in the chart set. In that order their identifiers are chart_03, chart_04, chart_28 and chart_32. Anthropic's initiating-coverage skill, in anthropics/financial-services, calls these the 4 mandatory charts of Task 4 (Chart Generation).